**Q: If I only have the attention for a few things when writing a Claude Code plugin skill, what matters most?**

The skill-development skill in plugin-dev names three things to focus on: strong trigger descriptions, progressive disclosure and an imperative writing style. It ties these to effective skills that load when needed and provide targeted guidance.

A strong trigger description is a frontmatter `description` in third person with specific phrases users would say; the `name` and `description` determine when Claude uses the skill. Progressive disclosure means keeping core concepts in SKILL.md and moving detail into `references/`, so that it loads only when needed. Imperative style means direct instructions such as "Start by reading the configuration file." instead of second-person wording such as "You should start by reading the configuration file."